**Finding an earlier line in the chat**

An hour into a debugging conversation, Viktor needs the SQL query that Claude wrote near the start. He has been scrolling up and skimming for it.

The Claude Code VS Code extension can search the conversation. Viktor clicks in the chat panel and presses `Cmd+F` on his Mac, then types the table name. On Windows or Linux, the shortcut is `Ctrl+F`.

The chat panel can sit in an editor tab or in a sidebar, and the sidebar has two extra requirements: the **New Look** setting must be turned on, and the extension must be version 2.1.339 or later. If Viktor keeps the panel in the sidebar and can't search, he should check that setting and his extension version.